Moving a hardware store's price-tag agent from the Claude API to AWS, a developer copies the request, including the line `anthropic-beta: computer-use-2025-11-24`, and looks for the place to attach it in Amazon Bedrock's InvokeModel API (`bedrock-runtime`).

The agent uses `computer_20251124`, a beta version of the computer use tool that lets Claude take screenshots, click and type. With InvokeModel, the beta value goes in the `anthropic_beta` array of the request body instead of in a header. The relevant parts of the body look like this:

```json
{
  "anthropic_beta": ["computer-use-2025-11-24"],
  "tools": [
    {
      "type": "computer_20251124",
      "name": "computer",
      "display_width_px": 1024,
      "display_height_px": 768,
      "display_number": 1
    }
  ]
}
```

On Amazon Bedrock, Claude Fable 5.2, Claude Mythos 5.2, Claude Opus 5.5, Claude Sonnet 5.5 and Claude Haiku 5.5 accept this version in addition to its regular models.